Something has to claim the queued work of a Claude Managed Agents environment whose type is `self_hosted`, and you don't have to write that component from scratch. Prebuilt options exist as a command-line worker in the `ant` CLI and as helpers in the SDKs. Both the Claude API and Claude Platform on AWS offer them with beta status, under the header value `managed-agents-2026-04-01`. Together they are called self-hosted sandbox workers.